The finance director at a startup that summarizes podcast transcripts asks a simple question: what is the most that the input for one summary can cost? Lena, the only backend developer, has no answer, because users upload transcripts of any length and the app sends whatever fits.

An input token limit, enforced with token counting in the Claude API, gives her one. The app calls `client.messages.count_tokens()` in Python before each request and sends only those under the limit. Input is priced per million tokens, and the models overview page lists that price for each model. With a limit of 200,000 tokens, the input of one request to Claude Opus 5.5 costs no more than about a fifth of its price per million input tokens. Lena notes in her reply that this ceiling covers the input side of a single request.